The `/draft-offer` skill in Anthropic's HR plugin gives Claude three extra tasks when an HRIS (human resources information system) connector is connected. The skill refers to this connector by the placeholder `~~HRIS`. With it in place, Claude is told to pull comp band data for the level and role, to verify headcount approval, and to auto-populate benefits details. These steps depend on the connection; the command also works standalone with details the user provides.